**Q: We only want Remote Control for Claude Code under the unified HIPAA configuration. Can we enable it and leave cloud sessions off?**

No, Remote Control needs cloud sessions on. In a Claude Enterprise organization with the unified HIPAA configuration, first let the waiting period pass: at least 1 hour after applying, and, if you had Zero Data Retention for Claude Code, until the **Cloud features aren't available yet** message is gone. An Owner then goes to **Organization settings > Claude Code**, turns on **Cloud sessions**, and after that turns on **Remote Control**, which is optional. If your managed or server-managed settings set `disableRemoteControl` to `true`, remove that key too, and ask developers to restart Claude Code.